Two things can look odd in Claude on an Enterprise plan. A model or effort level that you expected may be missing from the menu, or each new chat may open on the same model and effort level. In the second case you remain free to switch either one inside the chat. Both situations may trace back to your administrator, who may have turned the missing option off for your role or set up the starting combination for new chats.